**Params the API rejects alongside `compaction`, and how the Ruby runner copes**

Several params can't share a request with `compaction` under the `compact-2026-09-04` beta: `stop_sequences`, `context_management`, a forcing `tool_choice` of `any` or `tool`, and an output format given as `output_config[:format]` (including within each `fallbacks` entry) or as the deprecated `output_format`. The Anthropic Ruby SDK's beta tool runner drops them from the one request that asks for the summary and includes them again on later requests. This happens when you schedule a compaction with `#compact_before_next_turn`.